**Monorepo here, with Claude Approvals policy files in subdirectories. Can I make a root rule apply under those too?**

Set `nested: inherit` on the rule. In a Claude Approvals policy, that setting makes the rule also apply under policy files in subdirectories. For example, in a root `.claude/approvals.yml`:

```yaml
version: 1
rules:
  - purpose: "A change takes one person who isn't an author."
    paths: ["**"]
    nested: inherit
    verdict:
      claude: comments
      seats: [{ count: 1, from: [humans, "!pr/authors"] }]
```

There is one exception to know about: a parent policy file can bypass the rule with `nested: bypass`. So `inherit` extends the rule down into subdirectories, but it doesn't guarantee the rule against a policy file above it.